**Worked example: one report, two applications, with Dx Reporting**

Suppose a team wants a DevExpress report to appear in a Blazor app and in a WPF desktop app. The team adds Dx Reporting, the Claude marketplace plugin whose DevExpress XtraReports skills span .NET, ASP.NET Core, Blazor, WinForms, WPF and Visual Studio designer code patterns. Each stage of the work maps to a different part of the plugin.

1. **Build the report in code.** The report needs a table, group totals and page numbers. These belong to `devexpress-reports-core`, the skill for building, changing and fixing reports with the XtraReports runtime API on .NET and .NET Framework. It also covers `XtraReport` classes, bands, `XRLabel`/`XRTable` and expressions.

2. **Show it in Blazor.** The `devexpress-reports-blazor` skill adds, configures and fixes report viewers and the Report Designer in Interactive Server, WebAssembly and Auto apps. `DxReportViewer`, `DxDocumentViewer` and `DxReportDesigner` are among the components that it covers.

3. **Show it in WPF.** For the desktop app, the team turns to `devexpress-reports-wpf`, which applies to DevExpress WPF Reporting on .NET and .NET Framework. A `DocumentPreviewControl` can be embedded in a WPF window, and `PrintHelper` serves for quick previews.

4. **Consider the designer route.** If the layout were kept in a `.Designer.cs` file instead, the DevExpress Report Designer Expert agent would apply. That agent creates and modifies XtraReport layouts in Visual Studio and JetBrains Rider, working with those files and the Report Designer surface.